A developer building a scheduling helper for a yoga studio wants Claude to book classes, but every sample she finds arrives as one large program, and she cannot tell which lines matter. Anthropic's tutorial "Build a tool-using agent" for the Claude API suits her because it grows a calendar-management agent in five concentric rings. A ring is a complete, runnable program that adds exactly one concept to the previous one.

She starts with Ring 1, a single tool call, and works outward. Along the way she writes by hand the agentic loop, which keeps running tools and returning their results to Claude. At the end, the tutorial swaps that loop for the tool runner, an SDK abstraction. Each ring stands alone, so she can paste any one into a fresh file and run it without the earlier code.